**How to record token consumption for each dream (Python SDK)**

In Claude Managed Agents, a dream is a background job that turns a memory store and 1 to 100 past sessions into a cleaned-up memory store. Dreams are in research preview. This procedure keeps a log that explains each dream's charge.

**1. Note the inputs and the model at creation.** The model sets the price per token, since billing follows its standard API token rates. The sessions set the volume: cost grows roughly linearly with how many are supplied and how long they run.

```python
model = "claude-opus-5-6"
session_ids = [session_a, session_b]
dream = client.beta.dreams.create(
    inputs=[
        {"type": "memory_store", "memory_store_id": store_id},
        {"type": "sessions", "session_ids": session_ids},
    ],
    model=model,
)
```

**2. Poll until the dream stops.** The `usage` field changes while the status is `running`, so a mid-run reading is not final.

```python
while dream.status in ("pending", "running"):
    time.sleep(10)
    dream = client.beta.dreams.retrieve(dream.id)
```

**3. Write the totals.** The exact token totals are in `usage` on the dream resource, spelled `Usage` in the C# and Go SDKs.

```python
print(dream.id, model, len(session_ids), dream.status, dream.usage.input_tokens)
```

After a cancellation, `usage` can keep moving for a few seconds as in-flight work winds down. Retrieve the dream again until the numbers hold steady.

**4. Read the log.** When two rows share a model and a session count but differ in tokens, compare the session lengths, which are the other volume driver.

A script that creates many dreams is bound by the default rate limits that apply to dream creation during the research preview. Higher limits are requested from support at https://support.claude.com.